**Custom OIDC** is the option to select when connecting a SPIFFE workload (one identified under the CNCF workload identity standard, for example by SPIRE) to the Claude API with Workload Identity Federation. It appears after clicking **Connect workload** on the Claude Console's Workload identity page, at `platform.claude.com/keys/workload-identity`. From there a wizard creates three resources: a federation issuer, a service account, and a federation rule. Sending identical values to the Admin API is an alternative to entering them in the wizard.